**Q: I always believed system content could only go at the start of a conversation. Has the Anthropic Python SDK added anything for system content later on?**

Yes, that belief is outdated. Version 0.105.0 of the Anthropic Python SDK, released on 2026-05-28, added support for mid-conversation system blocks, meaning system blocks placed partway through a conversation. The same release added `usage.output_tokens_details`, support for custom file size caps, and the `claude-opus-4-8` model. A separate streaming addition came on 2026-06-24, when version 0.112.0 added client support for `system.message` streaming events.